`subject_prefix` is the field in an Anthropic federation rule's `match` object that targets the `sub` claim of a GitHub Actions identity token under Workload Identity Federation for the Claude API. Keep the rule as specific as the workload allows, matching only the runs you intend to trust. Loosen the field to `repo:your-org/your-repo:*`, paired with a `claims.ref` constraint, only if the rule must match multiple event types from the same repository. The trailing segment of `sub` varies among `ref:...`, `environment:...` and `pull_request`.